**Same "227 passed, 1 failed" every single time. Is something cached?**

*I ran Anthropic's async tool loop example against the Claude API three times. Ten quiet seconds, then identical numbers. Bug?*

That's the intended behavior, because `run_tests` runs no real tests. It's a stand-in that sleeps for 10 seconds and returns a fixed summary, `"<package>: 227 passed, 1 failed (test_login)"`. The program also sends no progress updates during the run. In Python the sleep can be interrupted:

```python
stop = threading.Event()

def run_tests(package: str) -> str:
    if stop.wait(timeout=10):
        raise RuntimeError("The test run was stopped.")
    # Real output is untrusted: escape its angle brackets.
    return f"{package}: 227 passed, 1 failed (test_login)"
```

Setting the `stop` event cuts the wait short, and the function raises the `RuntimeError` without returning a summary.